A chief information officer is asked by the board how far along the company is with workplace AI. Some employees only ask it questions, others do more, and he lacks a scale for describing the difference. Anthropic's guide to deploying Claude Cowork across the enterprise, announced on April 29, 2026, includes such a scale: a five-level maturity model for Claude Cowork adoption. Claude Cowork is Anthropic's desktop agent for roles such as analysts, lawyers and marketers. The model runs from chat Q&A, meaning asking a question and getting an answer, to department-wide plugins. Plugins are one of the ways, along with skills and commands, that Claude is customized to a work environment. Using the five levels in the guide, he can place the employees who only ask questions at the chat Q&A end and describe progress toward department-wide plugins.